**I've been hunting for some message class to instantiate in Anthropic's PHP SDK so I can send Claude a prompt. What am I missing?**

A plain associative array is enough. Each message has a `'role'` key and a `'content'` key, and a list of those arrays goes in the `messages:` named argument of `create`:

```php
use Anthropic\Client;
use Anthropic\Messages\Model;

$client = new Client();

$message = $client->messages->create(
    model: Model::CLAUDE_OPUS_5_6,
    maxTokens: 1000,
    messages: [
        ['role' => 'user', 'content' => 'Give me three uses for baking soda.'],
    ],
);
```

There are two levels of brackets: the outer array is the list of messages, and the inner one is your single user turn. The model and the token setting are named arguments too, written `model:` and `maxTokens:`. `Model::CLAUDE_OPUS_5_6` selects `claude-opus-5-6`.